**How to build a file search with the Google Drive API v3**

These steps follow the reference in the google-drive-api skill of the google-drive plugin (anthropics/claude-tag-plugins). Listing and searching both use `GET /files`, the method known as `files.list`.

1. **Write the filter in `q`.** Join terms with `and` or `or`, negate with `not`, and group with parentheses. Put string literals in single quotes, and escape any `'` or `\` inside them with `\`.

2. **Use an operator that the field allows.** `name` and `mimeType` take `contains`, `=` and `!=`. `fullText` takes `contains` alone. The time fields `modifiedTime`, `createdTime` and `viewedByMeTime` take `<=`, `<`, `=`, `!=`, `>` and `>=`.

```
(name contains 'report' or fullText contains '"exact phrase"') and modifiedTime > '2024-01-01T12:00:00'
```

3. **Set the scope.** `corpora` is `user`, `drive`, `allDrives` or `domain`, and `spaces` is `drive` or `appDataFolder`. The endpoint also accepts `driveId`, `includeItemsFromAllDrives` and `supportsAllDrives`.

4. **Sort with `orderBy`.** The keys are `createdTime`, `folder`, `modifiedByMeTime`, `modifiedTime`, `name`, `name_natural`, `quotaBytesUsed`, `recency`, `sharedWithMeTime`, `starred` and `viewedByMeTime`. Add ` desc` to reverse a key and separate several keys with commas, as in `folder,modifiedTime desc,name`.

5. **Page through the results** with `pageSize` and `pageToken`. The skill's reference caps `pageSize` at 100 and says that larger values are clamped.

6. **Select response fields.** The default set is minimal, so the reference advises passing `fields=` with exactly what is needed on each request. Keep `fields=*` for exploration and out of production loops.